**Q: New to this. Can I use the Anthropic client's error classes in my type annotations, not only as values? I'd also like to import the SDK's package.json.**

Both are supported from version 1.19.0 of the Anthropic TypeScript SDK, which was released on 2026-12-09. That release added support for using the client's error classes as types, so you can name one in an annotation such as a function parameter's type. It also added support for importing `package.json` from each package. If either one fails in your project, look at the SDK version you have installed and move to 1.19.0 or later.